**Q: Where is the admin setting for letting Claude work in a member's browser? We have CMEK on Claude Enterprise, and I know Computer access is blocked.**

Look for the Claude in Chrome item under **Organization settings** in claude.ai, at claude.ai/admin-settings/browser-extension. Claude in Chrome lets Claude use a member's browser, and it is encrypted with your customer-managed encryption key (CMEK).

You're right about Computer access: it is off under CMEK and can't be turned on. That setting is what lets Claude use a member's computer in chats on the web or in the mobile apps, and in cloud runs of scheduled tasks, so those uses are unavailable. It doesn't govern chats in Claude Desktop on that computer.